**I listed the installation settings for one of our Plugins and got only group entries. I thought an organization-wide entry was always there. Is the response broken?**

The response is probably correct. For an organization-owned Plugin, the Plugins API call `GET /v1/organizations/plugins/{plugin_id}/installation_settings` (Claude Enterprise only, excluding organizations with HIPAA readiness enabled) returns two kinds of entries: the Plugin's own organization-wide setting, and the setting that each RBAC Group holds for itself. The organization-wide entry is not guaranteed. While the Plugin inherits the default of its marketplace, it has no organization-wide setting of its own, so that entry is absent from the list. Before concluding anything, confirm that you did not filter with `target_type=rbac_group` and that you followed `next_page` to the end.